A freelance developer is making a helper for people who tinker with home-automation scripts. Two complaints arrive early. Users must restate their device names in every new conversation, and they must copy suggested fixes into their script files by hand.

Both problems involve files, and Claude Platform offers an Anthropic-schema client tool for each. That term means Anthropic publishes the tool's schema and trains Claude on it, while the application does the work.

The memory tool stores and retrieves information across conversations in files the developer controls, so device names noted on Monday can be read back on Friday. The text editor tool views and modifies text files to debug, fix and improve code, so Claude can open a faulty script and change it.

For both tools, the helper application must run every call that Claude makes and return the outcome as a `tool_result`.